Running agent sessions in production on a self-hosted Claude Managed Agents server calls for one container per session. A single polling worker that runs every session's tools in one process is suited only to a local experiment. To launch the containers, reuse the spawn-script approach from self-hosted sandboxes and adjust three items: how the environment key is handled, how the work item's secret is delivered, and which server address is used. Inside each container, the command that does the work is `ant beta:worker run`.